Paying a prorated charge for what is left of the billing cycle is how Anthropic bills a Claude subscriber who moves up from the Max plan to the Ultra plan, except for Google Play subscribers, who pay the new plan's full price. If that person has already claimed their monthly Claude API credits, a prorated portion arrives immediately. The larger Ultra credit amount then comes with every billing cycle that follows.